# The `/skills` menu in Claude Code

`/skills` opens a menu in Claude Code that writes the `skillOverrides` setting, which controls skill visibility from settings. Highlight a skill, press `Space` to cycle through its states, then press `Esc` to save the result to `.claude/settings.local.json`. One label differs from the stored value: the menu shows the `"user-invocable-only"` state as `user-only`.